**I've built plenty of OAuth flows. If `state` matches on my server, what's the harm in letting my CLI poll for the Sign in with Claude result?**

The `state` value ties a callback to a request, but a match doesn't show who approved that request. Anyone can start a sign-in in your CLI, send the link to another person, and wait. Once that person approves, your back end receives the callback and hands the result to the polling CLI, which is now signed in as the victim.

For Sign in with Claude (beta), don't receive the callback on your back end and pass the result to a waiting app by polling or similar means. Complete the sign-in on the device that started it.